# Five Misconceptions About Priority Tier on the Claude API

Priority Tier is one of the Claude API's legacy service tiers. An organization uses it through a capacity commitment, measured in input and output tokens per minute.

**"Any team with overload errors can sign up."**
Commitments are no longer available for purchase. Existing holders can keep using Priority Tier through their contract end date, and anyone else who needs guaranteed capacity should contact Anthropic sales.

**"It removes 'server overloaded' errors."**
The API prioritizes Priority Tier requests over all other requests, and this helps minimize those errors even during peak times. Minimizing is the stated effect, so errors remain possible.

**"Priority requests bypass rate limits."**
A request assigned to Priority Tier pulls from the Priority Tier capacity and from the regular rate limits at once. If serving it would exceed the rate limits, it is declined.

**"Seeing `anthropic-priority-*` headers proves the request got priority."**
Headers such as `anthropic-priority-input-tokens-remaining` appear when a Messages API request uses `service_tier="auto"` with a model that has a commitment. Their presence signals that the request was eligible for Priority Tier, and this holds even if it was over the limit.

**"An output token always uses one token of capacity."**
US-only inference is the exception. On Claude 4.6 and later models, a request with `inference_geo: "us"` draws 1.1 tokens of Priority Tier capacity per token, on input and on output, because it is priced at 1.1x. On Claude Opus 4.8, 2,000 output tokens from such a request consume 2,200. All other output tokens count one for one.